**A million tokens in, a million tokens out?**

*If Claude Mythos 5.2 has a 1M window, can it write me a response of that length in a single call?*

No, those are two separate limits. The context window on `claude-mythos-5-2` is 1M tokens by default, while output is capped at 128k tokens for each request. A job that needs more generated text than 128k tokens has to be spread over several requests.

Switching to the sibling model doesn't change either number. `claude-fable-5-2` has the same default 1M token context window and the same ceiling of up to 128k output tokens per request, so size planning for Claude Fable 5.2 and Claude Mythos 5.2 is identical.